**Where do I put the `thinking` setting in a Claude Managed Agents agent definition? I can't find the field.**

You can't find it because it isn't there. A Managed Agents agent definition has no `thinking` field at all. Thinking, the step where Claude reasons about a problem before it replies, is always on in Managed Agents, and the product chooses the thinking configuration itself.

This differs from the Messages API, where you pass a `thinking` parameter on a request and, on models that accept it, can send `{"type": "disabled"}` to turn thinking off. That request-level control has no counterpart in the agent definition, so there is nothing to add in order to enable thinking and no field for disabling it.